Does the Claude Console need an update after new key material is generated inside the key already attached to a workspace? No. The workspace stays attached to the same key, and nothing in the Console has to be edited. This holds for rotation within one customer-managed key (CMEK), whether the key is kept in AWS KMS, Google Cloud KMS or Azure Key Vault. It doesn't extend to swapping in another key, which an attached workspace can't do.